# Change request: move our Kubernetes cluster from 0.17.0 to 0.20.0 of self-hosted Claude Managed Agents

**Current state.** The cluster runs self-hosted Claude Managed Agents 0.17.0. We confirmed this from the name of the archive we installed from, which contains the release number.

**Proposed change.** Upgrade straight to 0.20.0. Any release earlier than 0.20.0 should be upgraded, and intermediate releases such as 0.18.0 don't have to be installed along the way.

**Impact.** The server will be unavailable while we switch releases, so this request includes a maintenance window.

**Risk.** The upgrade runs a migration, meaning a change to the database schema, and that change is irreversible. Going back to 0.17.0 might mean restoring a backup. In that case, everything written after the backup was taken is lost.

**Tools on the machine that runs the upgrade.**

| Item | Requirement | Reason |
| --- | --- | --- |
| New release | The `.tar.gz` archive | Each release ships in this form |
| `age` | Version 1.4.0 or later | The backup commands use this encryption tool |
| `pg_dump` | Same major version as the database server (16 or later) | A mismatch can make a restore fail |

Our database server is on major version 16, so `pg_dump` must be 16 as well. The operator will test that it connects before the window opens. Ours is a default install, so the password is in the `cma-server-db` Secret.

**Registry work before the window.** Build the images from the new archive, tag them with its release number, and push them. The old sandbox image must not be deleted from the registry, since some existing sessions continue to use it.